**Mode** and **Prompt verdict timeout (ms)** are two Inference hooks settings in Claude Enterprise that receive defaults the first time the AI security server's endpoint is saved: **Allow the request** and 5,000ms. **Mode**, under **Failure handling**, decides what happens when the server is unreachable or its verdict times out, and **Allow the request** lets the request proceed without inspection. The two save differently. **Mode** is stored the moment an option is selected, while a new timeout is stored only after a click on **Save changes**.